# Annotated Conversation: Planning a Week with Claude and Google Calendar

Marcus is on a Claude Enterprise plan, where an Owner has enabled the Google Calendar connector. He has connected his Google account and turned the connector on for this conversation.

**"Do I have any conflicts next week?"**
Marcus authenticated directly with Google, and Claude draws data only from the account he connected. It retrieves the minimum information needed to answer.

**"When is my next meeting with the product team?"**
His existing calendar permissions set the boundary of the search. Claude can search the calendars Marcus can access and no others.

**"Who's attending that one, and how long does it run?"**
Follow-ups belong in the same conversation. Attendees, event timing and duration, and related meetings and patterns are all things he can ask about next.

**"Add a 30-minute budget review to my calendar on Friday at 2 PM."**
This request moves from reading to changing the calendar. Marcus's conversation is in the **Auto** permission mode, in which Claude can make some changes without a prompt, yet Claude asks him to approve the new event. That behavior is possible on Team and Enterprise plans, where Claude can still ask before a change even in **Auto** or with a tool set to **Always allow**.

Marcus may also find fewer approval options than he expects, since an Owner or Primary Owner on those two plans can limit the approval choices for the connector.